**Listing smartphones and devices in Zoom Phone**

Listing smartphones through the Zoom Phone API takes the same granular OAuth scope as listing devices. In the endpoint-to-scope tables that the Zoom plugin keeps in the anthropics/knowledge-work-plugins repository (`granular-scopes.md`), the rows for List Smartphones and the rows for List devices carry identical values. An app that calls both endpoints therefore looks up a single scope name, which is `phone:read:list_devices:admin` or `phone:read:list_devices:master`.

```
List Smartphones   phone:read:list_devices:admin
List devices       phone:read:list_devices:admin
```